**Streaming and non-streaming results must agree in anthropic-sdk-ruby**

A message assembled from a stream must match the `Message` a non-streaming call returns, for GA and beta alike; CLAUDE.md in anthropics/anthropic-sdk-ruby states this requirement, and the two `resources/**/streaming_test.rb` suites check it. One way to break it without any error is to write a matching arm for `Models::X` and forget `Models::BetaX`, which turns that arm into a silent no-op for beta streams. Meeting the requirement means folding in all fields of `RawMessageDeltaEvent`, `MessageDeltaUsage` and their `Beta` counterparts.